**Choosing a permission mode or an MCP prompt tool in Python**

An application on the Python Agent SDK can choose the mode that governs tool usage, and it can designate an MCP tool for permission prompts. The mode is a `PermissionMode` value, for example `"acceptEdits"`, passed as `permission_mode`. The MCP tool is identified by a string passed as `permission_prompt_tool_name`. Both are fields of `ClaudeAgentOptions` and remain `None` unless set.

```python
from claude_agent_sdk import ClaudeAgentOptions


def build_options(mcp_tool_name: str) -> ClaudeAgentOptions:
    return ClaudeAgentOptions(
        permission_mode="acceptEdits",
        permission_prompt_tool_name=mcp_tool_name,
    )
```